Auto, the model router for Claude Enterprise, makes two choices for each new chat: which model to use and which effort level to apply. Claude bases both choices on the chat's first message, which it reads before choosing. When Anthropic released the router in beta on December 14, 2026, the three candidate models were Claude Haiku 5.5, Claude Sonnet 5.5, and Claude Opus 5.5.